An interior-design assistant keeps project notes between chats, and room photos sit in the same folder. Its developer wrote code that assumes every read targets a short text file. Then requests arrive to open a `.png`, and others ask for later portions of a long notes file.

Both patterns are expected with Claude's memory tool. The tool description that Claude sees says the `view` command displays image files with the extensions `.jpg`, `.jpeg` and `.png`. It also says that the text view is truncated for files longer than 16,000 characters.

The client-side handler should therefore be ready for `view` calls on image paths. It should also expect follow-up ranged views of long files, which use the optional `view_range` field. There, `[start_line, end_line]` requests specific lines and `[start_line, -1]` requests the rest of the file.